Marco, an operations engineer at a game studio, is listing the telemetry switches on his Claude Code hosts. He knows the general Claude Code controls and wants to learn whether running sessions on his own machines adds one, and whether Datadog metrics flow by default.

Claude Code self-hosted environments, in public beta on Team and Enterprise plans, add exactly one telemetry control of their own. Datadog operational metrics are off by default there, and an operator opts in by setting this variable:

```
CLAUDE_CODE_BYOC_ENABLE_DATADOG=1
```

It belongs on the runner, the process that executes Claude Code cloud sessions on the company's hosts, like the other telemetry variables. If Marco leaves it unset, the Datadog operational metrics stay off and he has nothing to disable.